"Failing open on unknown values" is a mistake that the CLAUDE.md contributor guide of anthropics/anthropic-sdk-python warns against. Under its rule, a permission or security decision treats an unrecognized value as a denial. The guide handles data differently: accumulators match the event types that they know and return everything else unchanged, which is how `lib/sessions/_accumulate.py` behaves.